**Why each `/feature-dev` phase deserves attention**

Catching issues before they reach production is the reason given for not skipping the Phase 6 code review. Preventing later confusion is why the Phase 3 clarifying questions deserve thoughtful answers. Understanding context depends on reading the key files that Phase 2 identifies, and the options in Phase 4 call for a deliberate choice of architecture. For complex features, running the whole seven-phase workflow is advised because it ensures thorough planning. These five points are the best practices of Anthropic's Feature Development Plugin.